Nadia is building a small tool in a Claude Code cloud session and wants Claude to fetch pages from platform.claude.com while it works. She wonders whether she must open up the network first.

She doesn't need to, provided the cloud environment uses **Limited** network access with **Allow package managers** checked, which is how a new environment is set up. Under those settings the default allowlist already contains these Anthropic domains: api.anthropic.com, docs.claude.com, platform.claude.com, code.claude.com, claude.ai, claude.com, support.claude.com, anthropic.com and www.anthropic.com.

Nadia only has to confirm the access level and the checkbox in her environment. If her organization has the unified HIPAA configuration applied, she should check that configuration's network rules for the reachable domains.